Deploying a slimmer prompt while Claude API conversations are still running has a price for those conversations. Their prompt cache starts over, and if the model is one that runs the preserved-thinking check (a check that detects edits to the conversation as sent), the thinking blocks in their history become invalid. The cause is a mid-conversation edit to `system` or `tools`. The preferred rollout limits the new values to conversations that begin after the deploy; if the harness cannot do that, account for what in-flight conversations will pay.